"Can I delete my kill switch now?" asks a developer whose recipe-planning agent has a counter that aborts the loop once spending gets too high. She has just given Claude Opus 5.6 a token allowance for the whole job and wonders whether the API will cut things off for her.

It won't. In the Messages API, a task budget (beta, header `task-budgets-2026-03-13`) goes in `output_config.task_budget`, and it is advisory. Claude paces itself against a countdown, but the API does not halt it at the number, and Claude Opus 5.6 might occasionally run past it to finish an action that would be more disruptive to interrupt. The enforced limit is `max_tokens`, which caps each request separately and ends the response with `stop_reason: "max_tokens"`.

```python
max_tokens=128000,  # hard cap per request
output_config={
    "task_budget": {"type": "tokens", "total": 64000},  # advisory target
},
```